The 1-hour prompt cache TTL (time-to-live) is the fallback on Claude Fable 5.2, Claude Fable 5.1 and their Mythos counterparts when a keep-alive is impossible. A keep-alive re-sends a request with `max_tokens: 0` to refresh the entry, but requests using structured outputs (`output_config.format`) or running inside a Message Batches request can't take that shape. For 5-60 minute gaps, mark them like this:

```json
"cache_control": {"type": "ephemeral", "ttl": "1h"}
```